A developer at a language-tutoring company wants to script the weekly review of who has access to the company's Claude Console organization. She holds the `developer` role, so she can manage API keys, yet she cannot get a credential for her script.

The script needs the Admin API, which manages members, workspaces, invites, and API keys programmatically. In a Claude Console organization, two of its credentials depend on the `admin` organization role: creating a Console Admin API key (it starts with `sk-ant-admin...`) and signing in with the `org:admin` scope to get an access token. The `developer` role covers only the playground and API key management.

She therefore needs someone with the `admin` role to provision the Console Admin API key, or she needs that role herself. The key travels in the `x-api-key` or `authorization: Bearer` header. The `org:admin` token goes in `authorization: Bearer`.